# Worked example: a team lists its recipe connector for Claude

Priya maintains a remote MCP server that gives Claude tools for searching public recipe data. Every user connects to the same `https://` URL. Her organization is on a paid Claude plan, which is what an account needs in order to submit to the Connectors Directory.

She finishes testing late on a Sunday and wonders whether she has to wait for an intake period. She doesn't: the developer portal at claude.ai/directory/manage accepts new submissions at all times. She selects **Submit new**, chooses **MCP connector**, and completes the steps.

Her manager asks which day the listing will be live, and Priya declines to name one. Anthropic scans every submission automatically for policy compliance, but some also go to a person for review, and how long that takes rises and falls with queue volume. In this example, hers is one of the submissions that a person reviews.

The approval comes through, yet the connector is still absent from the directory. An approved connector is listed only when **Publish** is selected on its page in the portal. Priya opens the page and finds no **Publish** button. The remedy in that situation is to ask an organization Owner, or anyone with the **Directory** permission, to publish it. Her colleague Tomas has the **Directory** permission, so he opens the same page and selects **Publish**.

One different choice would have changed the ending. Had Priya selected **Users connect to different URLs** in the Connection step, with **Multiple URLs** or **URL pattern**, Tomas could have published the listing only after it received the **Verified** label.